To fix postage, change shipping or switch the shipping profile on many Etsy listings, a seller can have several listings moved to another delivery profile together. The rates that buyers will pay are shown first, ahead of the move. In the Claude marketplace plugin Bulk Edit Listings for Etsy, this work is done by the skill named change-shipping-profile.